**The offline installer for Claude Desktop on 3P**

The offline installer for Claude Desktop on third-party (3P) includes two components that the app otherwise downloads from `downloads.claude.ai`: the VM workspace bundle and the Claude CLI binary. Deploy it on a network that cannot allow those downloads. Devices that already have the standard package follow a platform-specific procedure. On Windows it is called "Replace the standard package with the offline package on Windows", and on Linux it is "Switch between the standard and offline packages on Linux".